A university department's IT lead has outgrown a setup in which he can't give people different permissions by job, and he wants to bring in accounts that staff created with their work addresses. He is on Claude's Team plan, which lacks both abilities. Anthropic's pricing page lists role-based access and migrating accounts using your domains as Enterprise features.

Ten features are marked No on Team and Yes on both Enterprise plans. Besides those two, they are Claude Security, domain capture, SCIM (System for Cross-domain Identity Management), audit logs, the Compliance API, custom data retention controls, a HIPAA-ready offering and inference hooks. Enterprise (self-serve) and Enterprise (sales-assisted) each include the full set, so either version gives him what he needs, and he doesn't have to choose the sales-assisted plan for these features.